**First resend versus later resends**

The first resend of a replaced refresh token gets special treatment in Linked billing (Claude Platform OAuth, a Beta Service). Arriving at `auth.claude.com` within 30 seconds, it returns a fresh pair of tokens and revokes the pair you never received, which lets you repeat a refresh whose answer was lost. Two cases get `invalid_grant` instead: a token that was under 30 seconds old when it was replaced, and any resend after the first within the window. In both, the customer's connection stays.